A developer building a code-review helper wants an alert whenever the agent's saved notes fail to persist, and plans to watch only what the session reports. The helper runs on self-hosted workers for Claude Managed Agents (beta), with notes kept in memory stores that the worker syncs from the host.

Watching the session alone would miss sync problems, because the two kinds of failure show up in different places. When a sync fails, the worker writes the failure to its log and doesn't report it to the session. When the agent tries to write to a read-only memory store, the write is refused and the agent gets a tool error.

Build the sync alert on the worker's logs, and look for refused read-only writes among the tool errors the agent receives.